Lucía, IT coordinator at a publishing house, wants readable names beside each artifact publish in her weekly report. The identifiers in her rows do not start with `cart_`, so they are not Code Artifacts, and the `title` field gives her nothing.

In the Claude Compliance API feed (GET `/v1/compliance/activities`), `title` on a `claude_artifact_published` activity is deprecated and no longer populated. For an artifact that is not a Code Artifact, the route to the title is to take the activity's `claude_artifact_version_id` and look it up with Get artifact metadata.

Two cases leave the name blank. The id is absent when the publish isn't linked to an artifact version, so there is nothing to look up. The lookup also stops working once the artifact is deleted. In either case her report can print `claude_published_artifact_id` instead.